A food-truck collective's menu-planning agent was set up by a throwaway script, and its IDs survive only on a sticky note. A new volunteer wants a setup that the group can review and repeat.

In Claude Managed Agents, setup consists of definition files plus the `ant apply` command. The agent goes in `agents/<name>.md` (YAML frontmatter, with the system prompt as the body), and the environment, its sandbox configuration, goes in `environments/<name>.yaml`. Both are version-controlled.

```sh
ant apply --dry-run -v agents/menu.md environments/menu.yaml
ant apply agents/menu.md environments/menu.yaml
```

The first command prints the plan and changes nothing. The second asks, then creates, and rerunning it after an edit updates. The IDs land in `claude-lock.json`, which stays beside the files, because without it the next `ant apply` creates duplicates. Name the files explicitly, never `.` or a directory. An `ant` older than 2.18.0 should be upgraded first.